Amazon Bedrock (including bedrock-runtime) and Claude Models on Google Cloud (Google managed) have no workspaces. On those platforms, the token that discounts the retry of a refused Claude request is therefore tied to the caller identity. That token belongs to fallback credit, a beta feature. Besides those platforms, the beta is offered on Microsoft Foundry, Claude Platform on AWS, the Anthropic managed version of Claude Models on Google Cloud, and the Claude API itself.